# Decision guide: limiting who gets Claude Cowork on Claude Enterprise

Claude Cowork is the Claude product for delegating multi-step knowledge work. The right control depends on what you want to limit.

**You want to decide who can log in.** That is the job of single sign-on (SSO). It does not choose product surfaces.

**You want only some groups to have Claude Cowork.** Use role-based access controls (RBAC), which determine the Claude product surfaces a user can reach. Create custom roles that carry the Claude Cowork capability and assign them to groups. Built-in roles can't make this distinction: anyone on one gets Claude Cowork whenever it is on org-wide. If it is off today, leave it off until users are on custom roles.

**You are deciding when to migrate users to custom roles.** Two conditions must hold: the roles are configured, and each user you migrate belongs to a group that has a role. A user migrated without one loses access to every feature that custom roles control, until they receive a role or you return them to their previous role.

**You are considering turning Claude Cowork off.** Know what that leaves running. The unified Claude experience, which brings Chat and Cowork together on Enterprise plans, has a separate switch, `Chat and Cowork unified`, and stays on. Claude can still run code and work with files from a chat while all three of these settings are on:

- `Chat and Cowork unified`
- `Chat`
- `Cloud code execution and file creation`

The unified experience is not yet available to organizations with zero data retention, the HIPAA-ready configuration, or customer-managed encryption keys.